**I get confused about which account goes where in a Claude API federation rule. There's a Google service account and an Anthropic one. Which fields hold which?**

In a Workload Identity Federation rule for Google Cloud, the Google account is described under `match` and the Anthropic account is named under `target`:

```json
{
  "name": "gcp-inference-worker",
  "issuer_id": "fdis_...",
  "match": {
    "audience": "https://api.anthropic.com",
    "claims": {
      "sub": "104892101234567890123",
      "email": "inference-worker@my-project.iam.gserviceaccount.com"
    }
  },
  "target": {
    "type": "service_account",
    "service_account_id": "svac_..."
  },
  "workspace_id": "wrkspc_...",
  "oauth_scope": "workspace:developer",
  "token_lifetime_seconds": 600
}
```

Here `sub` is the Google service account's numeric unique ID and `email` is its address. The `audience` must be the exact value that your workload requests from the metadata server. `issuer_id` points to the registered Google issuer, and this example uses the `workspace:developer` scope with a 600-second token lifetime.